**Q: What relationship signals does the Common Room account-research skill recognize, and when does it consider a relationship to be going cold?**

The skill's signals guide, part of the Common Room plugin for Claude, lists four. A recently logged meeting shows an active relationship, with context available to draw on. No meeting in 90+ days is the marker for a cooling relationship, and the guide says to check in. An open opportunity in the CRM means a deal is active, so the advice is to coordinate with the AE (account executive). A champion changing jobs can cut either way, and the guide labels it a "relationship risk or opportunity". The 90+ day gap is the threshold that answers your second question.